A cloud platform engineer named Olumide runs Claude Code for his company through Amazon Bedrock. His team has its own inference profiles, each identified by an ARN, and he wants the choices that developers see in the model menu to point at those profiles.

Claude Code 2.1.73 added the `modelOverrides` setting for this purpose. It maps entries in the model picker to custom provider model IDs, and Bedrock inference profile ARNs are an example of such IDs. With it, Olumide can tie a picker entry to one of his team's profile ARNs.

The same release matters to him for a second reason. Claude Code 2.1.73 changed the default Opus model on Bedrock, Vertex, and Microsoft Foundry to Opus 4.6; it had been Opus 4.1. When building his mappings for that release, he should account for Opus 4.6 being the default Opus on Bedrock.